**Q: I'm writing up results for a spam-detection eval on the Claude API. Besides the model's score, is there a number reviewers will want for context?**

Yes, the majority-class baseline: the score a trivial system would get by always predicting the most common label. Start by counting the labels across the case set to see how they are distributed, then report that baseline alongside the model scores.

As an example, if 90 of 100 messages are legitimate, answering "not spam" every time earns 90% accuracy. A model at 91% looks strong alone and barely useful beside that baseline. The same check applies to any classification-style eval.